**What does "client-side tool" mean for data retention? I keep seeing the label on some Claude tools and I'm not sure why it matters.**

The label tells you where the work or the storage lives. On the Claude Messages API (`/v1/messages`), the `bash` tool and the `text_editor` tool run in your own environment. The `memory` tool uses client-side storage, so you control how long its data is retained.

All three are eligible for zero data retention, meaning Legacy ZDR as well as Enterprise Frontier Safeguards (EFS ZDR, in beta), and all three are eligible for HIPAA readiness. Don't extend that to every client-side tool, though: the browser use tool is client-side and ZDR eligible, yet it is not covered under HIPAA readiness.